**Q: Has anyone in Bristol Myers Squibb's leadership said why the company went with Claude?**

Greg Meyers, EVP and Chief Digital and Technology Officer of Bristol Myers Squibb (BMS), is quoted in Anthropic's case study on the company. He said: "Most enterprise AI stops at the chatbot. The real prize is the untapped value still trapped behind decades of data silos… Anthropic's Claude gives us the agentic capabilities, pace of innovation, and security necessary to connect our systems." The three qualities he names line up with the reasons given for BMS's selection of Claude Enterprise as its company-wide AI platform in May 2026.